**Getting a rejected async result to Claude**

An async tool result that a message thread refused with 404 `thread_not_found` still has to be delivered. Take the history your application keeps, add the result, and send everything with `"thread": {"type": "create"}` and the beta header `message-threads-2026-08-12`. This works because, on the Claude Messages API, any result that is valid in a request with no `thread` field is valid in a create request as well. Restarting a thread this way is called a replay.